An empty directory inside a container is the result of renaming the wrong half of a mount during a Docker Compose upgrade of self-hosted Claude Managed Agents from 0.15.0 or earlier. The new release expects container paths such as `/run/cma-server/` in place of `/run/cma-onprem/`, so custom mounts need editing. Apply that edit only to the text following the first colon of each `volumes:` line, which is the container path. Whatever precedes the colon is the host path and must keep its name.